Mei spent a while tuning the plan behind her synthetic airline-baggage questions. She hesitates before rerunning the parsing cell, worried that the new response will wipe out her edits.

The Claude Cookbook's Python notebook "Generate synthetic test data for your prompt template" guards against that. The planning text is the plan in `<planning>` tags that describes realistic values for the template's variables. The notebook, which uses `claude-sonnet-5-5`, looks for it in the response string `result` and saves it only under a two-part condition:

```python
planning_match = re.search(r"<planning>(.*?)</planning>", result, re.DOTALL)
if planning_match and not planning_text:
    planning_text = "<planning>\n" + planning_match.group(1).strip() + "\n</planning>"
```

A plan must be found, and `planning_text` must still be empty, as it is on the first run when it starts as `None`. Mei's variable already holds her edited plan, so the assignment is skipped and her version is kept.